**`getHeaderLine()` and `parse()` used together on one response**

`getHeaderLine()` and `parse()` both operate on the response that a `->raw` call returns in the Claude API PHP SDK. The first reads a header by name, such as a rate-limit header. The second produces the normal message. One request therefore supplies both.

```php
$response = $client->messages->raw->create([
    'model' => 'claude-opus-5-6',
    'maxTokens' => 1024,
    'messages' => [['role' => 'user', 'content' => 'Hello']],
]);

echo $response->getHeaderLine('anthropic-ratelimit-requests-remaining'), "\n";
echo $response->getHeaderLine('anthropic-ratelimit-tokens-reset'), "\n";
$message = $response->parse();
```